Successful responses do not prove that a Claude model is still a recommended choice. For a period before retirement, a model keeps answering requests even though Anthropic has stopped recommending it, and during that period it is likely to be less reliable than a fully supported active model. Anthropic points its users to a recommended replacement and assigns a date on which the model will be retired. The lifecycle term for a model in this position is Deprecated.